**My wrapper program drives `claude -p` with `--input-format stream-json`. After I get the answer I close the pipes, and then a background command dies with "Nothing reads the output any more". What am I doing wrong?**

You're closing stdout too soon. When a program passes `--input-format stream-json` to Claude Code and closes both stdin and stdout, background commands and Monitor watches can stop before they finish or time out. Claude Code reports this on stderr with `Nothing reads the output any more`.

The fix is to keep reading stdout until the `claude -p` process exits. That lets the background commands and Monitor watches finish.